A property-management company runs a maintenance-dispatch agent on Claude Managed Agents. Tenants occasionally report that no plumber was booked, and the developer has only the final message to go on.

OpenTelemetry tracing shows a request as a trace made of spans, each one a step such as a model request or a tool use. Three partner platforms that can receive these traces over the OpenTelemetry Protocol (OTLP) address agent problems: Raindrop handles agent monitoring and simulations, Sentry is for debugging broken code and misbehaving agents, and Splunk is for observing, evaluating, and securing agents.

Managed Agents turns appear in API tracing and not in SDK tracing alone. Someone with the Admin permission adds a destination in the Claude Console or Admin API. Selecting the Full content mode adds prompts and responses, so the developer can read whole conversations.